Looking through the redirect that follows a Claude account login, the developer of a gym-class waitlist app finds a code but nothing that says who the person is. He is tempted to create the account row right there.

In Sign in with Claude (beta), the identity arrives later, in an ID token that never passes through the browser. In Step 3 your back end sends the code and the PKCE code verifier, the random secret it stored when the sign-in began, to `auth.claude.com`, and the ID token is the reply.

Receiving the token isn't enough to write to the accounts table. Step 4 validates it, which includes checking `nonce`, another random value created and stored in Step 1. Creating or linking the user's account is Step 5, and it follows validation.